A trader holding shares into a results announcement wants to know how sharply the stock has moved after past announcements. The earnings-annotated stock price chart in the report template of S&P Global's earnings-preview-beta skill shows that history. It plots 1 year of daily closing prices as a line and places a vertical dashed line at each earnings date. Each line is labeled with the quarter name and the 1-day post-earnings move, in green for a positive reaction and red for a negative one.

The move has a fixed definition: compare the closing price on the earnings date with the close on the next trading day. The template's sample passes each event to `createAnnotatedPriceChart` in this form:

```js
{ date: '2025-05-15', label: 'Q1 FY26', move: '+3.2%' },
{ date: '2025-08-15', label: 'Q2 FY26', move: '-1.8%' }
```